**Q: New to terminals here. `ant` output is colorful on screen but goes plain when I send it to a file. Is something broken?**

Nothing is broken. By default, the `ant` CLI for the Claude API colors standard output only when that output goes to a terminal, so a pipe or a file gets plain text.

Two global flags let you decide for yourself. `--color` switches color on and `--no-color` switches it off:

```bash
ant models list --format json --color > models.txt
```

Environment variables also play a part. Either flag wins over `NO_COLOR`, so `--color` works even where `NO_COLOR` is set. Neither flag wins over `FORCE_COLOR`, so check for that variable if a flag appears to have no effect.